**Seeing who gave up and who received the primary owner role**

If an organization's primary owner role moves from one member to another, the Claude Compliance API activity feed (`GET /v1/compliance/activities`) names both people by tagged ID. The outgoing primary owner is in `previous_owner_id`, and the member who took over the role is in `new_owner_id`. Such handovers carry the activity type `primary_owner_transferred`, which can be used as a filter:

```
GET /v1/compliance/activities?activity_types[]=primary_owner_transferred
```